**Passing values to a Claude Code setup script**

A setup script that reads a variable configured on its Claude Code cloud environment won't find it set, because of the order of startup: the Bash script executes, and only afterward does the session apply the environment's variables. Define ordinary values directly inside the script. API keys and tokens call for a different first step, which is checking whether a network secret can supply the credential.